**How can I check that Claude Code is actually pointed at Microsoft Foundry?**

Run the `/status` command inside Claude Code:

```
/status
```

Look at the API provider line. On a Microsoft Foundry setup it reads `Microsoft Foundry`, shown together with the resource name or base URL you configured. The resource name is the value of `ANTHROPIC_FOUNDRY_RESOURCE`; the base URL is the value of `ANTHROPIC_FOUNDRY_BASE_URL`, if you supplied the full URL that way. Compare what appears there with your Azure resource.

If the provider line shows something else, confirm that `CLAUDE_CODE_USE_FOUNDRY=1` is set in the environment where you started `claude`, since that variable is what enables Microsoft Foundry.